Administrators sometimes need Claude Desktop to check users' `claude_desktop_config.json` MCP servers in Chat and Cowork, which by default escape the managed allowlist (`allowedMcpServers`) and denylist (`deniedMcpServers`). Others want local Code tab sessions, where Claude Desktop v5.1231.0 or later checks both lists by default, to enforce just the denylist. Either adjustment is made through one setting, `desktopMcpServersListScope`, which has to be delivered from a managed settings source.